`datahub-connector-pr-review` is a skill in the DataHub Skills plugin, which is listed in the Claude marketplace. It reviews DataHub connector implementations against 22 golden standards, the plugin's term for its set of connector standards. The review looks at six things: compliance, code quality, silent failures, test coverage, type design and merge readiness. The listing says to use the skill when reviewing connector code.